Relative buckets are the way to quote savings ceilings when Claude API costs are profiled from a pure code read. That situation means no usage and cost reports, no app-side usage logs, and no bill total. Each cost lever's ceiling, the most it could save, is described as "largest / medium / small", or given as an order-of-magnitude band. Specific figures are left out at this level of evidence.